`displayName` and `metadata` are the arguments that `$client->beta->vaults->create` accepts in the Anthropic PHP SDK. The method builds a vault, which Claude Managed Agents (beta) uses to hold MCP (Model Context Protocol) server credentials, and returns it with an ID that begins with `vlt_`. A vault can stand for a single end user: here the display name is Alice, and the metadata array carries her `external_user_id`.

```php
$vault = $client->beta->vaults->create(
    displayName: 'Alice',
    metadata: ['external_user_id' => 'usr_abc123'],
);
echo $vault->id . "\n"; // "vlt_01ABC..."
```